"Upgrade to a new release" is the standard procedure for a Claude Enterprise MCP tunnel, repeated for each install of the tunnel stack:

1. Verify the release.
2. Rebuild any images that you built.
3. Prepare the new release.
4. Apply the change.
5. Test the tunnel with a tool call.

No file should be changed until the release has passed the verification in step 1.